**Q: My agent chatters between tool calls ("Now I'll look up...") and nobody ever sees it. Can I turn that off to save time?**

On the Claude API you can prompt against it. The November 2026 Claude latency cookbook called this lever "no commentary" and added this to the system prompt: "Write no text outside your tool calls: no plans, notes, summaries or explanations. Nobody reads that text, and the customer waits while you write it." A final sentence about filling in its own recorder tool's arguments followed.

Test before adopting it. With Claude Opus 5.5 at medium effort, it changed neither p50 (median) nor p90 latency significantly in that cookbook's eval. Check accuracy on each model you'd run it with, because commentary can help keep a model on track on long-horizon tasks.